A `defer_loading` tool is ignored by the Claude API's preserved-thinking conversation check until something in the conversation names it. The check runs on models such as Claude Fable 5.1 and Claude Haiku 5.5 and requires replayed thinking blocks to match the `system` prompt, `tools` and messages that came before them. Three things can name the tool: a tool result, a tool-search result, or a `tool_addition`. The exemption lasts only as long as none of the three has done so.